A CopilotKit chat that talks to a Claude Managed Agent needs something to translate between Managed Agents, the agents Anthropic hosts, and AG-UI. In the finance assistant quickstart found at `managed-agents/copilot-kit-ag-ui` in `anthropics/claude-quickstarts`, Anthropic hosts the agent loop and CopilotKit renders the chat. The translation between Managed Agents and AG-UI is supplied by an upstream package published on npm under the name `@ag-ui/claude-managed-agents`.